Two addresses matter when working with Zoom's quality management endpoints: one to send requests to and one that holds the canonical machine-readable definition. Requests go to `https://api.zoom.us/v2`, and the OpenAPI JSON lives at https://developers.zoom.us/api-hub/quality-management/methods/endpoints.json. Both are recorded for the Zoom Quality Management API under the "Canonical Source" heading of `quality-management.md`, a file in the Zoom plugin within Anthropic's knowledge-work-plugins GitHub repository.